Usage totals look low, and an administrator at a shipping company suspects that some developers point Claude Code somewhere other than the company's LLM gateway, the service that forwards requests to the model provider.

To keep a managed machine's local sessions on the gateway, he sets both `allowedProviders` and the gateway's `ANTHROPIC_BASE_URL` in the managed settings file:

```json
{
  "allowedProviders": ["customEndpoint"],
  "env": {
    "ANTHROPIC_BASE_URL": "https://gateway.example.com"
  }
}
```

Claude Code then sends a local session's model requests to that URL or refuses the session. This requires Claude Code v2.1.285 or later.

Some traffic can still go directly to Anthropic: cloud sessions if a developer has a claude.ai login, voice dictation audio if a developer has a claude.ai login and no gateway credential, and version checks and telemetry unless nonessential traffic is turned off.